**Data inventory entry: Security posture attestation (claude.ai)**

**Description.** A record of how the organization stands on one security control, created when a person attests on the Security posture page in claude.ai.

**Stored by.** Anthropic.

**What is held per control.** The latest attestation, divided into fields and a comment.

**Contents and encryption.** The last column applies to organizations that use customer-managed encryption keys (CMEK).

| Item | Part | Encrypted with the organization's key? |
| --- | --- | --- |
| The control | Field | No |
| Value: Completed, Accepted risk, or Failed | Field | No |
| Time of the attestation | Field | No |
| End date, if any | Field | No |
| Account of the person who attested | Field | No |
| Copy of a control's current value (some cases) | Field | No |
| Written answer | Comment | Yes, if saved once the key is in effect |

**Note 1: the copied value.** This item is not always present. In some cases the fields include the current value of an automatic or information-only control. The copy is taken at the moment of attesting, so it reflects the control's value at that time.

**Note 2: the comment's origin.** The page can ask a question when someone attests. The written answer saved with the attestation is the comment.

**Note 3: key timing.** Setting up CMEK and the key taking effect are not necessarily simultaneous; the key might not take effect right away. A comment saved before the key takes effect stays under Anthropic's key. An inventory should therefore not list every comment as being under the organization's key simply because CMEK has been set up.